Daniel, a backend engineer at a logistics firm, has a small feature in mind for a tool his team uses on GitHub. He wants to send it upstream in the way the maintainers expect.

The tool is Claude Code Action, and the contributing guide in anthropics/claude-code-action lays out a six-step pull request process. Daniel starts by creating a new branch from `main`, then makes his changes and commits them:

```bash
git checkout -b feature/your-feature-name
git add .
git commit -m "feat: add new feature"
```

The third step is to run the tests, the type check and the format check:

```bash
bun test
bun run typecheck
bun run format:check
```

Next he pushes the branch and opens a pull request:

```bash
git push origin feature/your-feature-name
```

The last two steps are to ensure that all CI checks pass and to request review from maintainers.